A biology lab's data-cleaning agents run on Kubernetes under self-hosted Claude Managed Agents 0.14.0. Nobody ever configured outbound network access for the sandboxes, so the deployment uses the default. The lab is moving to 0.20.0 and wants the network behavior to stay as it is.

For upgrades from 0.14.0 or earlier on Kubernetes, `helm upgrade` requires `egress.mode`, and the setting has to appear in every sandbox values file, such as `cma-values.yaml`. Leaving it unset is no longer an option.

To keep the old default, the lab uses three settings together:

- `egress.mode` set to `publicInternet`
- `egress.clusterCIDRs`
- `egress.cmaServer`

The lab makes these edits in the copies of its sandbox values files that sit in the new archive's top directory. If it has more than one such file, each needs `egress.mode` before `helm upgrade` runs.